Eight production systems across 138 repositories were reviewed in twelve days by a single analyst using Claude Mythos Preview. By the estimate of the analyst's company, the same scale of review would otherwise have required a larger team and several months. The company was Booz Allen, a participant in the earlier limited-access program that Anthropic ran for Claude Mythos models.